A ski resort's operations app is about to use two packages in one call to Claude: Anthropic's ready-made PDF maker and the resort's own uploaded snow-report procedure. The developer copied the first entry to make the second and is unsure whether the word `anthropic` should be left in place.

It should change. Both packages are Agent Skills (folders of instructions, scripts, and resources), and the `type` field of each entry tells the Messages API where the Skill comes from. The value `anthropic` marks a pre-built Skill maintained by Anthropic. The value `custom` marks a Skill that the developer uploaded through the Skills API. In Python:

```python
container={
    "skills": [
        {"type": "anthropic", "skill_id": "pdf"},
        {"type": "custom", "skill_id": "skill_01AbCdEfGhIjKlMnOpQrStUv"},
    ]
}
```

The custom ID shown is a placeholder for the resort's generated ID. The request also needs the code execution tool in `tools`.